At a hospital research unit, a study coordinator is preparing to train nurses on lab draws and data entry. She wants the expansions of the lab and form shorthand in a draft protocol, and she wants them in one place.

The clinical-trial-protocol skill in Anthropic's anthropics/healthcare repository puts them in Section 10.14, the alphabetical abbreviation list that Step 4 tells Claude to generate. Its example list gives the laboratory terms ALT (Alanine Aminotransferase), AST (Aspartate Aminotransferase), ANC (Absolute Neutrophil Count) and CrCl (Creatinine Clearance). Clinical entries include LVEF (Left Ventricular Ejection Fraction), QTc (Corrected QT Interval), PK (Pharmacokinetics) and PD (Pharmacodynamics). For data collection it lists CRF (Case Report Form), eCRF (Electronic Case Report Form) and EDC (Electronic Data Capture).

These are sample entries. The list in her protocol is supposed to be complete and specific to that study.